Session Report, a plugin in the Claude plugin marketplace, draws its data from local transcripts. It reads the Claude Code transcripts stored in `~/.claude/projects` and uses them to build its explorable HTML report of session usage. The input for the report is therefore material already on the user's machine in that directory.